A new supplier has offered Hussein Georgiou, a buyer at a bicycle distributor, a good price, but the goods will sail with a carrier that his company has never used. He wants to know whether a tracking tool covers that carrier, and he wants to start following the cargo once it is booked.

The Terminal49 plugin for Claude addresses both needs. According to its listing in the Claude marketplace, Terminal49 lets users check supported shipping lines and create new tracking requests. The listing names further jobs as well: finding and monitoring ocean shipments and containers, and inspecting routes and transport events. Hussein could therefore first look for the carrier among the supported shipping lines, then create a tracking request, and afterwards review the route and the transport events for his cargo.